City-council minutes run long, and a civic-tech volunteer's script asks several questions about the same set. His instructions are one ordinary string, and he assumes that reusing them means rebuilding the request into nested objects.

Automatic prompt caching in the Claude API TypeScript SDK, the recommended approach, needs no such rebuild. The `system` value stays a plain string, and a top-level `cache_control` field caches the last cacheable block of the request. A typical call reads:

```typescript
const response = await client.messages.create({
  model: "claude-opus-5-6",
  max_tokens: 16000,
  cache_control: { type: "ephemeral" },
  system: "You are an expert on this large document...",
  messages: [{ role: "user", content: "Summarize the key points" }],
});
```

He places the minutes in that string and leaves it alone between runs, because caching is a prefix match and any changed byte invalidates everything after it.